**Building a Sanity project through conversation**

A brand-new Sanity project involves schemas, content and configuration, and all three can be set up simply by chatting with Claude, according to a Claude marketplace listing. The connector making that claim is named Sanity. It lets users create, query and manage structured content in Sanity from Claude, and setting up projects from scratch in a chat is one of the uses it advertises.